**Error: `must leave the wait tool available after its last message`**

`must leave the wait tool available after its last message` is part of a 400 error message from the Claude Messages API. It occurs when a mid-conversation tool change took away the wait tool used by async tools. The tool has to be available after the last message for as long as `messages` contain a running result or a late result, and this holds even after every call has ended.